**Three questions before uploading a photo library to Claude**

Will Claude Sonnet 5.6 see the metadata stored in each file? It will not, since no image metadata is passed to or parsed by Claude. Will the photos become training data? Anthropic does not train models on uploaded images. Can a photo be removed afterward? In general uploaded images cannot be deleted, so the answer depends on how the photo was uploaded: deletion is possible for images that went through the Files API, and the Files API is where it is done.